**Q: What do I put in Claude Desktop's config so it can use Claude Code as an MCP server?**

Add this to `claude_desktop_config.json`:

```json
{
  "mcpServers": {
    "claude-code": {
      "type": "stdio",
      "command": "claude",
      "args": ["mcp", "serve"],
      "env": {}
    }
  }
}
```

The entry defines a server named `claude-code` of type `stdio`. Its `command` and `args` together form `claude mcp serve`, which runs Claude Code as an MCP server over stdin and stdout. The server only exposes Claude Code's tools, and user confirmation for individual tool calls is the client's responsibility. If you get an error like `spawn claude ENOENT`, the client can't find the `claude` command, so replace `"claude"` in `command` with the full path to the executable.